# Using tool output in application code, not only in the prompt

Application code in an MCP (Model Context Protocol) client can read a tool's data itself. The Rust client from the "Build an MCP client" tutorial (2026-07-28 docs version) shows a small case: when a tool returns an array, the output gains a line of the form `[{name} returned {} items]`, filled with the tool's name and the array length. A tool that returned five entries would produce a note reporting 5 items.

```rust
if let Some(Value::Array(items)) = &tool_result.structured_content {
    final_text.push(format!("[{name} returned {} items]", items.len()));
}
```

The field that supplies this directly usable data is `structured_content`.